**One blocking finding per break**

A pull request with three separate compatibility breaks draws three separate findings, each blocking and each at the top severity, Important, to be fixed before merge. None may be downgraded to a nit, whatever the version number says and however deliberate the change appears. Only two conditional allowed cases escape this treatment. That reporting rule comes from REVIEW.md, the review instructions for the Anthropic Terraform provider in anthropics/terraform-provider-anthropic.